Per-repository grants became a requirement for the GitHub access in Claude Code agent proxy profiles, and policies created before that may carry the legacy value "all", which cannot be assigned anymore. The other two values are "none", granting no access, and "list", granting exactly the repositories in `repos` along with read-only access to those in `read_only_repo_ids`. In the Compliance API, these values appear in the `github_access` entries of a `ccr_agent_proxy_profile_created` activity, in the field `access_mode`.